**Q: My SSE client treats `content_block_start` as an empty header and only saves data from the deltas, because that's how text blocks work. With Claude's web search turned on, my saved results are always blank. Why?**

That assumption holds for text blocks but loses search results. In Anthropic's example of a streamed web search on `claude-opus-5-6`, the `web_search_tool_result` block delivers its entire results array inside the `content_block_start` event. The very next event is `content_block_stop`, and no `content_block_delta` events come between them:

```sse
event: content_block_start
data: {"type":"content_block_start","index":2,"content_block":{"type":"web_search_tool_result","tool_use_id":"srvtoolu_014hJH82Qum7Td6UV8gDXThB","content":[...]}}

event: content_block_stop
data: {"type":"content_block_stop","index":2}
```

When a Messages API start event has the block type `web_search_tool_result`, read `content_block.content` from that event and save it there.